Two engineers at a hotel chain replay guest conversations from their concierge bot on Claude Haiku 5.5 and disagree about whether it loses earlier reasoning. Neither wrote down where the test ran or whether the check was enforced.

Their disagreement concerns preserved thinking, in which the Claude API verifies that a `thinking` block returns with the same system prompt, tools and earlier messages that produced it. Availability of its opt-in controls is a per-platform matter, and defaults differ by model and by surface. An unset field can mean the check is recorded but not applied.

A preserved-thinking migration report therefore opens with its assumptions, ahead of any measurement:

- scope
- traffic classes
- platform and model
- enforcement status
- quality bar

With those five items recorded, the engineers can see whether their numbers describe the same setup.